**Could members lose old Cowork tasks when HIPAA gets switched on?**

*Asked by a chatty team lead:* Some of my people have Cowork tasks from months ago that they haven't touched but swear they'll need someday. Our Claude Enterprise org is about to get the HIPAA configuration. Should I be worried?

Yes, and have them back up their local work before the configuration is applied. Afterward, members' computers can permanently delete Cowork (local mode) tasks, meaning tasks from local Cowork sessions in Claude Desktop, that have been inactive for 30 days. If your administrator sets a different cleanup period, that period applies instead. Tasks untouched for months would be past the 30-day mark, and because the deletion is permanent, the backup belongs on the checklist before the Primary Owner applies the configuration.